Diego, a student building a recipe finder, generated a starter project for Cloudflare Workers and opened the main file. It contains a calculator demo he never asked for. He has written tools for an Express-based MCP server before and worries that he must now learn a new way to do it.

He does not. The `build-mcp-server` skill in Anthropic's mcp-server-dev plugin says to replace the calculator example that the `remote-mcp-authless` template puts in `src/index.ts` with one's own tools, using `registerTool()`. This is the same API as in the skill's Express scaffold, because the `McpServer` instance is identical in both. Diego deletes the calculator code and, inside `init()`, calls `this.server.registerTool()` once for each tool, giving it a name such as `"search_items"`, a config object and a handler, just as he did with Express.